An Owner messages Jonas to say the command-line tool he requested is now available to Claude in his Slack channel. He returns to yesterday's long thread, asks Claude to run it, and the tool isn't there. He's about to report that the change failed.

The change may be fine. In Claude Tag, tools like this come from the channel's environment, the shared setup script, variables, and network access level that sessions run with. Threads already underway keep the environment they started on, so an existing thread won't show the change. The right test is a fresh thread in the same channel: Jonas starts one and asks Claude to use what was added, for example by running the tool the setup script installed. If it runs there, the new environment is in place for that channel's new sessions.